**`start_block_index` to `end_block_index`: a half-open range**

`start_block_index` and `end_block_index` describe a half-open interval over a search result's `content` array: the start is included and the end is not. They belong to `search_result_location` citations, which the Claude Messages API attaches to text that draws on your `search_result` blocks. The start is the 0-based position of the first cited text block. The end is always greater than the start, so a range is never empty. When a result contains just one text block, its citation reads:

```json
{"start_block_index": 0, "end_block_index": 1}
```